**Troubleshooting: Claude's Microsoft 365 connector on a work or school account**

These entries cover three problems whose cause lies with administrators.

**Symptom: an error says that an administrator must grant app permissions.**
You tried to connect before admin setup was done. Ask your organization's Microsoft Entra Global Administrator to complete consent. On a Team or Enterprise plan there is a second requirement: your Claude organization owner also needs to enable Microsoft 365 in organization settings.

**Symptom: Claude can search, but no write tools appear.**
Write tools are the tools that let Claude act, for example by sending email, changing calendar events or posting in Teams. They need two extra admin steps. A Microsoft Entra administrator has to consent to updated permissions, and your organization has to enable write tools for your account. If you connected before write tools launched, or before the Teams write tools launched, ask your admin to complete both steps.

A dated change also affects this symptom. On or after December 9, 2026, write tools that are still blocked by default will be turned on and set to Needs approval. The exception is a deliberate block: if your admin has set those tools, or the whole connector, to Blocked, they are not turned on.

**Symptom: Claude refuses a file or email that you can open yourself.**
On Enterprise plans, your organization may be blocking certain Microsoft Purview sensitivity labels in Claude. Items with a blocked label are refused by the connector, and so are items whose label can't be determined. Your own ability to open the item in Microsoft 365 doesn't change the result. Affected emails are also omitted from mail folder lists, so a missing message can have the same cause.